**Q: I keep seeing "Claude Platform" mentioned. Is that just another name for the chat app, or something for developers?**

It's for developers. Claude Platform is what Anthropic provides for building Claude into your own products. It is meant to take you from your first call to production, and three pieces make up that path: the API, Claude Console, and MCP, which stands for Model Context Protocol and connects Claude to external services. If your goal is to have Claude working inside software that you ship to your own users, Claude Platform is the offering to look at.